A property-maintenance app has finished moving its own work-order workers to a fresh credential, and the developer wants to retire the previous one but never wrote down its identifier.

Self-hosted Claude Managed Agents includes an admin CLI, `cma-server-admin`, at the top of the release archive. Its `list-keys` command finds the ID of the old environment key, and it takes the same `-base-url`, `-env`, and `-key-file` flags as `mint-key`. With the server API key in `ANTHROPIC_API_KEY`, pass that ID to `revoke-key`:

```bash
echo "$ANTHROPIC_API_KEY" | ./cma-server-admin revoke-key \
  -base-url http://127.0.0.1:8400 -env env_01595EKxaaTTGwwY3kyXdtbs \
  -key-id etok_01AbCdEfGhIjKlMnOpQrStUv -key-file -
```

The local address needs a running port-forward to the server, and any other server address can be passed as `-base-url` without one. Revoke only when no worker uses the old key, because a worker still using it gets a `401` error and gives up its session.